Four `admin_` tools, six `analytics_` tools and three `search_` tools add up to a set of 13. Names such as `admin_user_overview`, `analytics_audience` and `search_unified` show the prefix pattern, one from each group. This tool set belongs to Gainsight (Customer Communities), the plugin in the Claude marketplace that links a Gainsight Customer Community with Claude.